The tunnel stack, in MCP tunnels on Claude Platform (research preview), is the pair of containers that you run inside your own network to attach to a tunnel. One container is the proxy, Anthropic's routing component, and the other is cloudflared, Cloudflare's open-source tunnel connector. A single stack serves a single tunnel. For availability, the stack can be replicated across hosts.